**Metrics: "the API rejected it" versus "we never got through"**

*I run separate counters for error responses and for network failures. Which exception types does the Anthropic Java SDK give me to split them?*

Catch `AnthropicServiceException` first. Every exception that the SDK throws for an error response from the Claude API extends that class, so one block covers all of them. A connection failure throws too, as a subclass of the broader `AnthropicException`, so a second block picks it up along with any other kind of failed request.

```java
try {
    Message message = client.messages().create(params);
} catch (AnthropicServiceException e) {
    IO.println("The API returned an error response");
} catch (AnthropicException e) {
    IO.println("Another failure, such as a connection failure");
}
```

In this snippet, `client` is your `AnthropicClient` and `params` is your `MessageCreateParams`.